Two services at a bike-share company use Claude on AWS. Rider support runs on Amazon Bedrock, while an older repair-ticket sorter runs on Amazon Bedrock (bedrock-runtime). An engineer wants both to check prompt size before each call and assumes that the similar names mean identical support.

Token counting, which estimates a message's input tokens ahead of sending, has different coverage on the two.

| Platform | Token counting for the Messages API |
| --- | --- |
| Amazon Bedrock | All models |
| Amazon Bedrock (bedrock-runtime) | Claude Opus 4.6, Claude Opus 4.5, Claude Sonnet 4.6, Claude Haiku 4.5 |

Rider support can therefore count for whichever model it uses. The ticket sorter can count only while it stays on one of those four models, and it does so through Amazon Bedrock's `CountTokens` API. A model outside the list, such as Claude Sonnet 5.5, has no token counting on bedrock-runtime.